A travel-booking assistant has to work out which buttons and fields a hotel page offers. The developer has been feeding raw HTML to the model, which buries the controls in markup and can carry hidden text.

The `read_page` member of Claude Platform's browser use tool (`browser_toolset_20260801`) is the better fit. It returns the page's accessibility tree as text, and each element carries a reference such as `[ref_2]`. The optional `filter` parameter decides what the developer's executor includes:

| `filter` | Elements returned |
| --- | --- |
| omitted | every visible element |
| `"interactive"` | visible interactive elements only |
| `"all"` | elements outside the viewport as well |

To list the booking controls currently visible, the input is:

```json
{ "filter": "interactive" }
```

The executor builds this output in its own browser. It should draw on what the page renders, not raw DOM source, so that hidden text doesn't reach Claude.